**Is Block planning to use Claude for its customers as well, and not only for internal engineering?**

Yes, that's what Bradley Axen, Block's Head of AI Capabilities, described as the next phase in his October 2026 interview with Anthropic: bringing these technologies to customers through Block's products. He saw just as much value in helping a small business handle the back-of-house operations it doesn't want to spend time on, or in helping a Cash App customer manage their finances. Axen called Claude "a whole new lever in technology" that can change what people expect software to do for them, and he imagined AI responding to customer needs by building new interfaces on the fly. His prediction was that Block's products will increasingly be built on demand with AI to solve specific problems.